Someone who has an application idea expressed only in plain language, and who wants a complete, build-ready design for it, can get that design while staying inside a Claude conversation. This works because the generation engine of an AI-powered application design tool is exposed to Claude over MCP, the Model Context Protocol. The tool is Pega Blueprint, and the piece that makes its engine available to Claude is the Pega Blueprint connector.